Cost estimates from a construction-bidding agent on the Claude API take too long, and the trace blames the tools rather than the model. A supplier's price service is asked about the same lumber grades repeatedly, occasionally hangs, and a PDF export runs before the estimator sees any total.

All three problems can be fixed in application code. First, cache the results of repeated lookups, so a second request for the same lumber price is answered from the stored result. Second, add timeouts, so that a hung call to the supplier cannot hold the agent indefinitely. Third, move slow tools off the critical path, the chain of steps that the user is actually waiting on, where the task allows it. The PDF export can happen after the total is shown. A price that the total depends on has to stay on the path.